`/phone/rooms/{roomId}` addresses one Zoom Room in the Zoom Phone API and supports three methods. GET gets a Zoom Room under a Zoom Phone license, PATCH updates such a room, and DELETE removes the Zoom Room from a Zoom Phone account. The operation ID for removal begins with a capital letter, while the other two begin in lowercase, as shown in the Zoom plugin's Phone reference in anthropics/knowledge-work-plugins.

```
GET    /phone/rooms/{roomId}   getZoomRoom
PATCH  /phone/rooms/{roomId}   updateZoomRoom
DELETE /phone/rooms/{roomId}   RemoveZoomRoom
```